**A `NotSupportedException` from the C# AWS client**

When C# code using `AnthropicAwsClient` from the Anthropic SDK's Anthropic.Aws package hits a `NotSupportedException`, one known cause is a kind of request that the AWS gateway doesn't support. On 2026-10-20, release 0.7.0 of the package made the client throw this exception deliberately for such calls. The requests in question are those made through:

```csharp
UserProfiles.ActionUrls
```